Exam season is over, and Mr. Adeyemi no longer wants the time boundaries he set in Claude while marking chemistry papers. The daily nudge feels unnecessary now, and his Fridays are free again. Two different actions remove these settings, both found in Claude on the web or Claude Desktop under Settings > Wellbeing (Settings > Time and focus in the older layout). To remove the break reminder, which is the nudge after a set amount of daily time, he clears its dropdowns. To remove quiet hours, the reserved windows with light friction, from Friday, he clicks Friday to deselect it. Removal of quiet hours works day by day. Both controls are in beta on Free, Pro, Max, and Ultra plans.